A sales operations manager is eager to start using a new tool, but legal's review turned up serious problems marked 🔴 and 🟠. He needs to know why signing is delayed. Under the stakeholder-summary skill in the commercial-legal plugin of Anthropic's claude-for-legal repository, the summary still runs to two paragraphs, and its title line reads NEEDS CHANGES.

The first paragraph says what the agreement is. The second explains what legal is pushing back on and why. It states how many things are going back to the counterparty and gives the main one in plain English, for example: "they want the right to use our data to improve their product, which means our competitors' instance gets smarter from our data". It ends with a realistic assessment, such as "They'll probably agree" or "This might be a sticking point — will keep you posted."